**Q: My Claude API rate limit is basically reserved capacity, right? I want to plan as if that throughput is always promised to us.**

No. Claude API limits are ceilings: they describe the maximum usage that your organization is allowed, and they are not guaranteed minimums. A published number tells you how far you may go, without promising that you will always get that much.

The limits serve several purposes. They mitigate misuse of the API, help manage capacity, reduce unintentional overspending, and distribute resources fairly among users. Anthropic designs them to prevent abuse while having as little impact as possible on common customer usage patterns. For capacity planning, read both your spend cap and your rate limits as upper bounds.